A marketing director at an e-learning company receives a weekly report that opens with a long list of totals. She reaches the end unsure which figure matters most or whether any of them is good news.

Two tips in the metrics-review skill of Anthropic's product-management plugin, found in the anthropics/knowledge-work-plugins repository on GitHub, target this problem. The skill tells Claude to start with the "so what", meaning the most important thing in the metrics review, and to lead with it. It also tells Claude always to show comparisons against the previous period, the target or a benchmark, because "Absolute numbers without context are useless." If no analytics tool is connected, the skill has Claude ask the user for the metric values plus comparison data such as the previous period and targets, so the director should have those figures ready.